**Balancing cost and performance in a computer use workload**

The resolution at which screen images are sent affects both cost and performance when Claude Sonnet 5 operates a computer. If cost is a particular concern, send images at 720p or 1366×768, which are cheaper while still performing strongly. If the aim is a sound middle ground, internal testing at Anthropic points to 1080p. The ideal configuration for a given use case comes from testing it directly, and trying different effort settings is a further way to adjust computer use behavior on Claude Sonnet 5.